"HTTP error" messages on a Claude API OpenTelemetry destination include a status code, and each code has a likely cause:

| Status | Likely cause |
| --- | --- |
| 401 or 403 | A wrong authentication header |
| 404 | A wrong path in the **OTLP endpoint URL** or the **Traces endpoint URL** |
| 408, 429, or 5xx | The endpoint was overloaded, limited the rate of requests, or had an error |
| Another 4xx | The endpoint refused the request, for example because of its size or format |

Hover over **Failing** in the Claude Console's **Delivery** column to see the status.